**`agent_toolset_20260401` in a minimal agent file**

`agent_toolset_20260401` is the tool entry in this minimal Managed Agents definition for `ant apply` (Anthropic CLI, 2.18.0 or later). Its `default_config` sets the permission policy to `auto`, and its `configs` list switches off `web_fetch` and `web_search`, which leaves the `claude-sonnet-5-6` agent without web access. The Markdown after the closing `---` becomes the system prompt.

```markdown
---
name: Summarizer
model: claude-sonnet-5-6
tools:
  - type: agent_toolset_20260401
    default_config: {permission_policy: {type: auto}}
    configs:
      - {name: web_fetch, enabled: false}
      - {name: web_search, enabled: false}
---

You are a helpful assistant that writes concise summaries.
```